**Subdirectory `.claude/settings.json` files in a monorepo**

A `.claude/settings.json` file inside a subdirectory, such as `packages/api/.claude/settings.json`, holds the committed Claude Code settings for that area. Each such file must be self-contained rather than layered on a root settings file. Write into it everything sessions started in that area need, for example `worktree` options, `additionalDirectories`, and `Read` deny rules. The same holds for a subdirectory in a large single-tree codebase.